**`storage_profile_still_required`**

`storage_profile_still_required` is an HTTP 400 error code from the Claude API's beta Update Workspace endpoint (`POST /v1/organizations/workspaces/{workspace_id}`). It reports that the storage in the request is bound to a different user profile from storage the Workspace has attached, or from active or draining storage the Workspace once had for safeguards data, meaning the data Anthropic's safeguards systems retain. Detaching storage that the Workspace uses only for transcripts clears the error. Detaching safeguards storage does not clear it, so that case calls for a new Workspace.